Subject weights, likely format, a professor's hobby horses (favorite recurring topics) and a recommended study emphasis are the four parts of a forecast that a law student can get from old exams. Reaching them takes several stages: collecting the past exams and checking how many there are, reading each one on its own, comparing them to separate consistent features from changing ones, and merging the result with the current syllabus. This is the workflow of exam-forecast, a skill in the claude-for-legal law-student plugin published by Anthropic.